Claude Platform on AWS, the Claude API, and Claude Models on Google Cloud (Anthropic managed) share the same prompt caching lineup. On each of the three, the feature that reuses prompt prefixes is offered through two APIs. The Messages API provides it with the status Available, and Managed Agents provides it in Beta. All models are covered in both cases.